An engineering manager at a ticketing company is tired of rephrasing requests because the model keeps solving a slightly different problem. Two projects have dragged on for weeks, and code review produces long comment threads. He looks for reports from teams that faced the same thing. One comes from an unnamed customer quoted on Anthropic's AI agents solutions page, who said of Claude Fable 5.2: "It understands the intent behind every prompt I've given it. I haven't had to say 'No, I meant…' a single time." The customer also reported that projects pushed along with other models for weeks "got finished and approved by our teammates in a few days with Claude Fable 5.2, and the humans reviewing its code had less to say." These results describe that customer's own experience.